Two Macs on the same office network behaved differently: one displayed a notice about a new version, and the other simply had the new version the next time it started. The network engineer needed to know which proxy each one used. The answer depends on how the Claude Science desktop app opens on the Mac.

- **In a browser tab**, it checks for updates in the background and shows **Update available**. Update connections use the app's proxy settings.
- **In its own window**, it downloads updates by itself and installs them when the app quits. Update connections use the proxy in macOS network settings and the certificates that macOS trusts. If the member's account can't write to the app or its folder, it skips the background check.

The standalone app has closed, and Claude Science is now in Claude. Access ended December 16, 2026 (January 8, 2027 for Enterprise).